Two services at a ski-resort software company were each tested at a shallow and a deep reasoning setting. The lift-status announcer passed the same checks either way. The staff-rota builder failed many more checks at the shallow setting. The engineer has to recommend a setting for each.

These are two standard shapes of a Claude API effort sweep, which compares pass rate and cost across `output_config.effort` levels on one model. The announcer's curve is flat: the lower setting does that workload's job, so it can run there. The rota builder's curve is steep: the higher setting is earning its cost, and the team now has a measured number behind the extra spend instead of a fear. Before trusting the flat result, he confirms the sample included a known hard case, because easy tasks flatten curves. Each reading holds only for that workload on that model.